**Design note: learning agent design from Claude Code and Computer Use**

*Context.* A team plans to build its own AI agent with Claude and wants concrete examples to study before writing a design.

*Proposal.* Use two Anthropic applications as case studies. Claude Code is an agentic coding assistant that runs in the terminal. Computer Use is a set of tools that lets Claude interact with a desktop environment and its applications. Both are practical tools, and both are AI agents in action, so examining what makes them successful can inform the team's own agent work.

*Suggested order.* Start with Claude Code: set it up and try it on a small sample project to see how it operates. Move on to Computer Use. Finish by asking what makes the two applications succeed as agents.

*What to look for.* The two applications demonstrate four key principles of effective agents. The team can turn each one into a question for its own design:

- **Tool integration and usage:** which tools does our agent have, and how does it use them?
- **Multi-step task execution:** can it carry a task through several steps?
- **Environmental interaction:** what environment does it act on? For Claude Code that is the command line, and for Computer Use it is a full desktop with websites, desktop applications and visual interfaces.
- **Autonomous problem-solving:** how does it work out solutions on its own?

*Expected result.* After studying both applications, the team should be able to answer all four questions for its agent, with Claude Code and Computer Use as reference points.